**Getting JSON with no preamble from Claude 3-era models**

When a program has to parse Claude's reply, introductory sentences ahead of the JSON get in the way. For Claude 3-era models, the evaluation output of the Claude Cookbook's RAG (Retrieval Augmented Generation) guide from July 2, 2024 describes a way to remove them: start Claude's response for it with an opening curly brace, `{`. Claude then goes straight to JSON, giving shorter output that code can read more easily. The technique is called prefilling.